**Q: I'm listing the credentials on a Claude Tag Bundle and only 20 come back, though we have more than that. Can I ask for a bigger batch?**

Yes, up to 100 at a time. Twenty is the default page size of the Claude API's beta List Bundle Credentials endpoint. The optional `limit` query parameter changes how many items each page holds, and it accepts numbers from 1 through 100:

```bash
curl "https://api.anthropic.com/v1/organizations/claude_tag/bundles/$BUNDLE_ID/credentials?limit=100" \
    -H 'anthropic-version: 2026-10-21' \
    -H 'anthropic-beta: experimental-claude-tag-2026-10-21' \
    -H "Authorization: Bearer $ANTHROPIC_API_KEY"
```

When a Bundle holds more credentials than fit on one page, send the response's `next_page` cursor as the `page` query parameter to fetch the rest.